Tracking agency spending patterns, exploring teaming partners, analyzing vendor competition and finding relevant opportunities at federal, state and local agencies are four tasks that one Claude marketplace listing groups together. The listing frames them as the result of bringing U.S. procurement intelligence into an AI workflow, and it describes a product for searching government procurement and spending data from Claude. That product is GovTribe.